# Change review: four proposed Claude for M365 deployment changes

An administrator submitted four changes for review and asked whether any of them puts users' on-device data, such as chat history and uploaded skills, at risk.

**The test applied.** Office starts Claude for M365 by reading the manifest, taking the URL in `<SourceLocation>`, and opening it in an embedded browser. That browser picks storage by the scheme, host, and port of the page. It never consults the add-in's ID, version, or display name, which makes the manifest a pointer to a site, much like a bookmark, and not a container for data. The question for each change is whether the address stays the same.

**Change 1: bump the manifest version.** Approved. The version is not part of the storage lookup, so the data stays intact.

**Change 2: issue a new add-in ID to clear an Admin Center cache.** Approved. Office sees a different ID, while the browser sees the same address and opens the same store.

**Change 3: move users to a store listing published with a new ID.** Approved. Going to a different listing means a new add-in ID and does not mean new storage.

**Change 4: move one team from the store listing to a sideloaded manifest.** Approved, with a check. Moves between a store listing and a sideload keep the data in either direction. Confirm which manifest will be sideloaded, because swapping the standard manifest for the custom third-party one alters the history list that users see, even though storage is untouched.